**Q: We're a small sales team starting from nothing in monday. A colleague told me the monday CRM plugin for Claude can set up a pipeline for us and even give a morning rundown of deals. Is that right?**

Your colleague has it right, going by the plugin's Claude marketplace listing. The monday CRM plugin can build a pipeline from scratch, so having none yet is a case it covers. It can also start your day with a ranked deal briefing, and it can spin up a forecast dashboard. You ask for each of these in plain language. The listing adds that every skill writes back into monday as a real update, doc, or dashboard.